**Causes behind `session.thread_status_terminated`**

`session.thread_status_terminated` tells a Claude Managed Agents (beta) client that a thread in a multiagent session has terminated. It carries `session_thread_id` and `agent_name`. Example causes include:

- The thread was archived.
- The thread hit an unrecoverable error.
- The thread was an advisor consultation thread and the consultation ended. An advisor is a model that the primary thread consults mid-turn for strategic guidance.

A retryable error produces a different event, `session.thread_status_rescheduled`.